**Q: Our PAC file hands out a SOCKS proxy, yet I'm seeing `npm` traffic from Claude's tasks on Macs go straight out. Why?**

The sandboxed shell, where Claude Desktop on 3P runs the commands of a task, skips SOCKS proxies on macOS and Windows. When your PAC (proxy auto-configuration) script returns only SOCKS proxies for a host, commands connect to that host directly. When the operating system's proxy settings name only a SOCKS proxy, commands connect directly to every host.

There are two fixes. You can change the script so that it returns a `PROXY` or `HTTPS` entry for each host that must go through a proxy. Alternatively, pin a proxy from managed configuration, which is done with the `egressProxyUrl` or `egressProxyPacUrl` key.